"What do I even search for?" asks the developer of a website-accessibility fixing agent built on the Claude API. She has a folder of transcripts and wants to know which of the prompt's process rules Claude follows.

Each scaffold instruction, meaning a rule about how to work, demands some visible artifact. Five kinds are worth counting:

- plan-file writes
- forced reasoning blocks
- capped or repeated reads
- per-edit suite runs
- narration phrases

If her prompt says to run the tests after every change, she counts suite runs. If it says to reread a page template before editing, she counts repeated reads. For every marker she subtracts its occurrences in the prompt itself, so static text is not counted as engagement. A corrected count near zero shows an ignored rule, and removing that rule will not lower cost while the text is cached.